**Nothing to export, nothing to hand over**

Before turning on her own encryption key for a recipe-scaling app built on Claude, a developer drafts two tasks: export the key to send to Anthropic, and prepare her cloud's key service to receive users' uploaded recipes. Both tasks can be deleted.

Under customer-managed encryption keys (CMEK), the key stays in her key management service (KMS). It never leaves, and Anthropic keeps no copy of it. The stored data doesn't travel the other way either: it never goes to the KMS.

What crosses between Anthropic and her cloud is data keys, the keys Anthropic uses to encrypt stored data. When data is written or read, Anthropic asks the KMS to wrap (encrypt) or unwrap a data key with her key, and that work happens where her key lives.